**Why would `except anthropic.RateLimitError` swallow a billing problem? That class is about request rate, I thought.**

In the Anthropic Python SDK, `RateLimitError` matches HTTP status 429, whatever caused it. The Messages API also answers with a 429 when the monthly spend cap is reached, using the error code `enforced_spend_limit_reached`. A `RateLimitError` clause listed first takes that error too. List the narrower class above it, and the 429 clause is left with only the remaining 429 responses. This needs the latest SDK version:

```python
client = anthropic.Anthropic()

try:
    client.messages.create(
        model="claude-opus-5-6",
        max_tokens=1024,
        messages=[{"role": "user", "content": "Hello, Claude"}],
    )
except anthropic.EnforcedSpendLimitReachedError as e:
    print("Monthly spend cap reached:", e.api_message)
except anthropic.RateLimitError as e:
    print("Rate limited. Request ID:", e.request_id)
```